Per-level misconception / common error notes are a required part of the teacher plan under English language arts rule R5 of Anthropic's `k12-lesson-differentiation` skill. For each tier, the notes supply three things: the common errors specific to that tier, a teacher prompt, and a signal for pulling a small group. In reading lessons they address comprehension errors, and in writing lessons they address craft or structure errors.